Devon is building a terminal-based client for the Model Context Protocol (MCP). He likes how code editors suggest the rest of a word as he types, but his interface has no dropdown widget, and he worries that the protocol requires one.

It does not. MCP completion, the mechanism by which servers suggest values for prompt and resource template arguments, is designed for interactive experiences similar to IDE code completion. One typical presentation is a dropdown or popup menu that appears as users type, where they can filter the options and select one. That presentation is only an example, though. The protocol mandates no particular user interaction model, and implementations may expose completion through whatever interface pattern suits them. Devon is free to present the suggestions in whatever form fits his terminal.